Over a long weekend, a museum's archive-cataloguing job sat paused at its spending cap. On Monday the admin page still showed "paused", although the job had already failed with a timeout.

Two behaviors of workflow runs explain this. A workflow run is the many-thread job an agent starts under dynamic workflows in Claude Managed Agents (beta). First, pausing might not stop the run's clock. A run's lifetime is 24 hours by default, and one left paused can outlive it and end with `result.error.type: "timeout_error"`.

Second, a run ending while paused goes straight to `workflow_run.status_ended`; no `workflow_run.status_running` precedes it. The admin page cleared its paused flag only on `status_running`, so the flag stuck. It should clear the flag on `status_ended` as well. To keep the work, raise or remove the session budget before the run's lifetime passes.